**Why sampling parameters, schemas or images can become unavailable**

If sampling parameters are not being sent in a Swift app that uses Claude through Apple's Foundation Models framework, one possible cause is a model in the retry chain that doesn't accept them, since they go out only when all models do. Schemas and images likewise require support from the whole chain. Thinking and effort are handled per model instead, and a level pinned with `fixedEffort:` becomes the nearest one that each retry model takes. The chain is the requested model plus those from the `fallbacks:` parameter in `ClaudeForFoundationModels`, which is in beta.